A junior associate at an investment fund has one evening to get up to speed on an unfamiliar manufacturer. A stack of long company filings sits unopened, and he cannot read them all before the morning meeting.

Bigdata.com, available in the Claude marketplace, addresses this situation in its listing with the line "Read every 10-K so you don’t have to." The method that the listing describes is to ask about a company. The user then gets the filings, transcripts and estimates that matter, "ranked, cited and collapsed into one answer." For the associate, that means asking about the manufacturer by name and starting from a single response, with citations leading back to the documents behind it. This description of the result is the claim of Bigdata.com's listing.